Reviewing a colleague's pull request for an Android video feature, a senior developer wants to check the code against Zoom's own documentation and needs to know where that is. The colleague worked with the `zoom-video-sdk-android` skill, which belongs to the partner-built Zoom plugin in Anthropic's `knowledge-work-plugins` repository.

That skill lists three items under "Key Sources":

- Docs: https://developers.zoom.us/docs/video-sdk/android/
- API reference: https://marketplacefront.zoom.us/sdk/custom/android/index.html
- Broader guide: `../SKILL.md`

The first two are web addresses on Zoom domains, one for the Android Video SDK docs and one for the API reference, so the reviewer opens those to verify the code. The third is a file in the repository. Its relative path points one level above the `android` folder, to the parent `SKILL.md` in `skills/video-sdk/`, which the Android skill labels the broader guide.